**I assumed rerouting requests was the only offboarding lever for EFS. Is it?**

A colleague told me our platform has other options for ending Anthropic's Enterprise Frontier Safeguards (EFS) for a customer, but I only ever heard about moving their traffic.

**Reply:** Your colleague is right. Besides moving the customer's traffic off EFS, a platform can remove the customer's eligibility mark or delete the customer's user profile.

Both actions show up in later status checks. After you remove the eligibility mark, `programs.efs` on the user profile reads `null` (`None` in Python and Rust, `nil` in Ruby, `Optional.empty()` in Java), and that is expected. If you handle a status change event and retrieving the profile named in `data.user_profile_id` returns a 404 error, the user profile was deleted.